Which Claude model should power an app for Yoruba and Italian speakers? Availability will not settle it, since multilingual support comes with every Claude model. The decision rests on a trade-off: how good the output must be in the app's languages, set against the price and response time the app can accept. Working through it means comparing model tiers, which is what the Models overview on Claude Platform is for.